**Exercises: will Claude 4.7 and later models resize this image?**

On the Claude API, Claude 4.7 and later models belong to the high-resolution image tier. Each image may have a long edge of up to 2576 px and may cost up to 4784 visual tokens. The cost is found by dividing each side by 28, rounding each result up, and multiplying: `ceil(width / 28) * ceil(height / 28)`. Decide for each image whether it is resized.

**1. An 800x600 thumbnail.** The cost is 29 × 22 = 638 tokens and the long edge is well inside the limit. It is processed at its own size.

**2. A 2560x1440 screenshot.** Dividing gives 91.4 and 51.4, which round up to 92 and 52. The product is 4784, exactly the maximum, and 92 × 28 = 2576 also meets the edge limit. No resize occurs.

**3. A 2400x1800 photo.** Its long edge is under 2576 px, but the cost is 86 × 65 = 5590 tokens. It is downscaled, and the token limit is the cause.

**4. A 3000x500 banner.** At 108 × 18 = 1944 tokens the cost is acceptable, while the width is too great. Here the edge limit forces the resize.

Exercise 3 shows the usual situation. For an oversized image, Claude chooses the largest size with the same aspect ratio that satisfies the edge limit and the token limit together, and for most photos and screenshots the token limit is the tighter one. Code that needs the processed size has to compute it against both limits, since scaling the long side to the edge limit is not enough.